If the cache marker simply belongs at the end of whatever can be cached, PHP code can skip locating that block itself. Claude API prompt caching offers automatic placement on the last cacheable block. In the Anthropic PHP SDK this comes from passing `cacheControl:` directly to `$client->messages->create(...)`, at the same level as `model:` and `messages:`, instead of setting a `'cacheControl'` key inside an individual text block.